Served configurations in third-party (3P) deployments of Claude Desktop got more tolerant error handling in v1.32352.0 (2026-08-17). An invalid connection value was reported by the name of its field, and the organization's other settings stayed in force. A non-Anthropic model entry was skipped with a warning, where it had previously invalidated the whole configuration.